**Givebutter in the Claude marketplace**

Givebutter is a platform for fundraising and donor management. Its listing in the Claude marketplace, which carries the tagline "Manage your fundraising", describes the platform as trusted by tens of thousands of nonprofits. That figure is the listing's own claim.

The listing offers an app that links an organization's Givebutter account to Claude. Once the two are connected, a team works with its fundraising data conversationally, by asking questions in plain language. The listing sums up the difference as "no exports, no dashboards, no switching tabs."

Part of what the app covers is the movement of money. It can look up donations, transactions and payout activity, and it does so across a nonprofit's campaigns. It also covers results: a team member can check how a campaign is performing, and can make the same check for an event or a fundraising page.

Givebutter itself builds and maintains the app. Sign-in runs through OAuth, an authorization method, and the listing says that authentication is handled securely this way. The user keeps control over the access that has been granted and is free to disconnect the app at any time.